The document type of a source sets the location format of its Claude API citations, the references that tie a claim to a supporting passage. Plain text yields character indices, PDF yields page numbers, and custom content, where the developer supplies a list of content blocks, yields block indices. The counting base differs: character and block indices are 0-indexed, whereas page numbers are 1-indexed.